Guaranteeing that Claude's script uses one specific tool is not something a Claude API request can do. Take a tool that only code may call under programmatic tool calling (code execution tool `code_execution_20260120` or later):

```json
"allowed_callers": ["code_execution_20260120"]
```

Trying to require this tool returns an HTTP 400 `invalid_request_error`, because `"direct"` is absent from its callers. You can add `"direct"` to the list, or stop naming the tool and leave the call to Claude's code. The parameter behind the rejection is `tool_choice`, which cannot force programmatic calling of any tool.